AI Fluency for pK-12 Train the Trainer, the Claude Academy course that prepares pK–12 educators to facilitate AI fluency training for colleagues, has a listed length of 45 minutes. It does not award a completion badge, so finishing the lessons does not earn the learner one.